**Confirmations with nobody watching**

An overnight job on Claude Managed Agents (beta) has no person available to approve tool calls from its dynamic workflow runs. Ignoring a call that paused for confirmation leaves it waiting with no time limit, and blanket approval defeats `always_ask` by making it always allow. Denial is the right unattended answer. The calls concerned come from `always_ask` or from `auto` with no determination, and the client loop recognizes them as `agent.tool_use`, `agent.mcp_tool_use` or `agent.custom_tool_use` events with `evaluated_permission` equal to `ask`.